Agents, where Claude is given basic tools and plans how to use them, stand out for flexibility. Compared with workflows (predefined series of calls to Claude), an agent allows a more flexible user experience and far more flexible task completion. Claude can combine its tools in unexpected ways, which lets one agent complete a wide variety of tasks.